"Claude wired into your world" is one of four topics in Anthropic's "Claude Code: Advanced" workshop. It covers MCP servers, which give Claude access to tools and data that it can't see from the filesystem. The topic also goes through the plugins and the GitHub app that Anthropic considers worth installing on day one.